**Scheduled work stopped overnight on a Windows PC**

Each morning, Lucía, an operations coordinator, relies on a scheduled task that runs in Claude Desktop on an unattended Windows PC. One day the task hasn't run and the app is closed. IT had installed a newer version in this third-party (3P) deployment, with `disableAutoUpdates` set and `installedUpdateEnforcementEnabled` set to `true`, so the app restarted itself after nobody clicked **Relaunch to update**.

On Windows, that automatic restart covers installs from the `.msix` package. Claude Desktop closes and switches to the newest version on the device, and Windows may then open it. If Windows doesn't open it, scheduled tasks and other background work stop until someone opens Claude Desktop. Lucía opens the app to end the stoppage. Administrators whose restart configuration reaches Windows devices should plan for someone to check that the app is open afterward.